To explain an outcome to a user, an agent has to know which limit applied. Anthropic's single agent loop kit therefore has skill authors write hard limits into the skill, even though enforcement happens elsewhere: in the template's words, "Hard limits are enforced in the tools." Each rule that a skill lists is accompanied by the reason for it. The place for these rule-and-reason pairs is the section titled "Rules and why" in the kit's skill template, `skill/templates/skill-template.md`, in the repository anthropics/single-agent-loop-kit.